Servers at a restaurant group ask a tablet assistant about wine pairings mid-service, while a second tool drafts next season's menus at leisure. Both call Claude Opus 5.5 through Microsoft Foundry. The developer wants the menu tool on Claude Opus 5.6 and the tablet assistant kept quick, and looks for a request setting to adjust.

On Microsoft Foundry the request isn't the place to look. The deployment sets the speed there, instead of the `speed` field that selects fast mode in a Messages API request elsewhere. When migrating from Claude Opus 5.5, the choice is between two deployments:

* `claude-opus-5-6` gives Claude Opus 5.6 at standard speed.
* `claude-opus-5-5-fast`, the existing deployment, is the one to keep for fast mode.

The menu tool therefore points at a `claude-opus-5-6` deployment, and the tablet assistant stays on `claude-opus-5-5-fast`, which means it remains on Claude Opus 5.5.